A translation agency keeps client style guides in a Java system and wants Claude to search them. The first prototype passes calls and results back and forth by hand, which the team would like to stop maintaining.

The Java SDK's tool runner (beta) runs tools when Claude calls them and manages the conversation. Setup has three parts: an annotated input class, a `BetaRunnableTool` whose function returns `BetaToolResultBlockParam.Content`, and the runner itself.

```java
@JsonClassDescription("Search documents for relevant information")
static class SearchDocuments {
    @JsonPropertyDescription("Search query")
    public String query;
}

BetaRunnableTool searchDocuments = BetaRunnableTool.of(SearchDocuments.class, input -> {
    String result = "..."; // matches for input.query
    return BetaToolResultBlockParam.Content.ofBlocks(List.of(
        BetaToolResultBlockParam.Content.Block.ofText(
            BetaTextBlockParam.builder().text(result).build())));
});

void main() {
    AnthropicClient client = AnthropicOkHttpClient.fromEnv();

    BetaToolRunner runner = client.beta()
        .messages()
        .toolRunner(MessageCreateParams.builder()
            .model(Model.CLAUDE_OPUS_5_6)
            .maxTokens(1024)
            .addUserMessage("How do our style guides format dates?")
            .addTool(searchDocuments)
            .build());

    for (BetaMessage message : runner) {
        IO.println(message);
    }
}
```

Iterating over the runner yields each `BetaMessage`.